**Comparing the three hook utility scripts in plugin-dev**

The plugin-dev toolkit, kept in the anthropics/claude-plugins-official GitHub repository, helps developers build Claude Code plugins. One of its seven skills, hook-development, covers the hooks API and event-driven automation. That skill ships three utility scripts meant to be run before a hook is deployed: one validates, one tests and one lints. They differ mainly in what they take as input.

| Script | Input | Purpose |
|---|---|---|
| `validate-hook-schema.sh` | a `hooks.json` configuration file | finds structural errors and common issues |
| `test-hook.sh` | one hook script plus a JSON input file | tries the script on sample input |
| `hook-linter.sh` | one or more hook scripts | flags common issues and best-practice violations |

The validator is concerned with configuration. It takes the path of the file to examine:

```bash
./validate-hook-schema.sh path/to/hooks.json
```

The tester works on an individual hook script, exercising it with sample input before it reaches Claude Code. Options come first, followed by the script and then the input file:

```bash
./test-hook.sh [options] <hook-script> <test-input.json>
```

The linter is the one whose usage line accepts a list of scripts. A single name is enough, and further names can follow it:

```bash
./hook-linter.sh <hook-script.sh> [hook-script2.sh ...]
```

A shell glob therefore lints a whole set of scripts in one command, as in `./hook-linter.sh ../examples/*.sh`. A developer who has edited `hooks.json` reaches for the validator, one who wants to see how a script responds to input uses the tester, and one who wants the script reviewed against best practices uses the linter.